Paying for a Pro, Max, Team, or Enterprise plan gives a person a paid Claude subscription from Anthropic, but one way of accessing Claude is not covered by that payment. For example, a Max subscriber who wants to start using Claude's application programming interface faces a separate charge. The services that require this separate payment, on all four of those plans, are the Claude API and Console.